The page at https://modelcontextprotocol.io/community/communication holds the published communication guidelines for the Model Context Protocol (MCP) community. Those guidelines concern how contributors communicate and document decisions, and existing MCP protocol functionality is left unaffected by them. They are the reference implementation of SEP-994, the SEP dated 2025-07-17 that set up these new community processes.